Chat and Cowork unified, the new unified Claude experience for Enterprise plans, lets work move across devices. A member can begin a task in the Claude desktop app and pick it up later on web or mobile. The experience brings chat and Cowork together on all three platforms, with longer tasks running in an isolated cloud environment that Anthropic manages.